About 12 finished pages, 6-8K words and 8-12 embedded charts mark a checkpoint in assembling an equity research report with the initiating-coverage skill from Anthropic's financial-services repository. At that point pages 6-17 should be done, filled with company research carried over from Task 1 and the accompanying images. The skill gives these figures as the result expected after Phase B of Task 5.